Kenji is counsel to a family-owned distributor that is being sold. His job is to prepare documents for the buyer and predict what the buyer will object to, so a tool built for reading someone else's files seems a poor fit.

The corporate-legal plugin in Anthropic's claude-for-legal repository treats his work differently. According to its cold-start-interview skill, sell-side is about anticipating the buyer's findings and managing information flow outward, not reviewing inbound documents, and this shapes how the diligence-issue-extraction skill behaves when sell-side context is set.

If the attorney works sell-side at all, the M&A module adds three questions: who decides what goes into the data room, whether a disclosure memo or issues log anticipating the buyer's flags is prepared, and who on the business side (corp dev, CFO, functional heads) helps populate the data room.